**Rescuing a Claude Code conversation stuck on a tool name error**

A conversation that fails on every turn, and also on `/compact` and `--resume`, with `String should have at most 200 characters` can be recovered. Run `claude update` and resume it; the newer Claude Code fixes the name while loading the transcript, and the conversation works again. The cause lies in releases older than v2.1.281, which left a tool call's too-long name in the history, so the API refused the conversation each time it was re-sent. The field at fault is `tool_use.name`.